Projects approved to run Claude Opus 5.6 with zero data retention (ZDR) can skip a setup step that other projects face on Claude Models on Google Cloud (Google managed). Without that approval, requests to `claude-opus-5-6` on this platform are refused with status 403 for as long as the step is undone. Claude Opus 5.6 carries a 30-day data retention requirement, and the setting to turn on here is data sharing.